**Why analytics skills come last**

Real questions from co-workers reveal whether forecasting, cohort or funnel skills are needed, so Anthropic's data team places those analyst skills at the end of a rollout, after the data-access skill exists. Four steps precede them: settling permissions, then distribution, then telemetry from the first day, then a knowledge index of internal docs and incident feeds once the data path is stable. This is the sequence the team recommended on August 13, 2026 for putting a Claude Tag data analytics agent into Slack.